**The control plane's tool list and permission rules**

Anthropic's control plane supplies each Claude Code self-hosted session with its tool list and permission rules, sending them along with the work payload. Under the default configuration, routine tool calls are pre-approved, and that includes `Bash`. In the Accept edits permission mode, Claude can also make most file edits without asking in most cloud sessions. Self-hosted environments run those cloud sessions on your own infrastructure and are in public beta on Team and Enterprise plans.